The home partition on Tomasz's research workstation is small, and his larger disk is mounted at `/data`. He has been thinking about moving his coding assistant's personal folder there and leaving a symbolic link behind.

Claude Code has a direct way to relocate it. By default, it uses `~/.claude` in the home directory for configuration that applies to all projects on the machine. Setting the `CLAUDE_CONFIG_DIR` environment variable makes Claude Code keep personal settings, session history and plugins in a different directory instead. Tomasz sets the variable in his shell before he starts Claude Code:

```bash
export CLAUDE_CONFIG_DIR=/data/tomasz/claude-config
```

With the variable set, his personal settings, his session history and his plugins live in that directory rather than in `~/.claude`.